# The Administrative Layout of Claude Enterprise

An administrator of Claude Enterprise works in three places: Organization settings, the company's identity provider, and Claude Console. A fourth location, the managed settings for Claude Code, belongs to the organization's platform lead.

**Organization settings** hold most of the controls. Groups and roles, connectors, governance, spend, and visibility are all found there. When the question is what a group is allowed to do, the answer is changed in Organization settings.

**The identity provider (IdP)** is a system such as Okta, Microsoft Entra ID, or an equivalent. It stores group definitions and group membership, and Claude reads both through the identity sync. When the question is who belongs to a group, and groups sync, the answer is changed in the IdP.

**Claude Console** is the place for API keys and developer access.

Administrators commonly mix up the first two places. With synced groups, membership is edited in the identity provider and permissions are edited in Organization settings. Adding a new analyst to a synced Finance group is an IdP task, while changing what that Finance group may do is an Organization settings task.

Inside Organization settings, roles gate every action. Each member holds a role, which is either a custom role that the organization defines or one of four built-in roles: Primary Owner, Owner, Admin, and User. The exact capabilities attached to each built-in role shift as the product evolves, so the Roles and permissions help article is the place to check the current capability matrix. An administrator therefore needs to know both where a control lives and whether their role allows them to use it.